**`name`, `description` and `metadata` in `anthropic_beta_bedrock_memory_store`**

`name`, `description` and `metadata` are read-only attributes of `anthropic_beta_bedrock_memory_store`, the Anthropic Terraform provider's data source (public beta) for a memory store, a named container for agent memories on Amazon Bedrock. `name` gives the store's human-readable name. `description` is free text about what the store contains, and it is an empty string when unset. `metadata` holds key-value pairs for the user's own use.

```
name        (String)
description (String)
metadata    (Map of String)
```